Marisol runs a commercial window-cleaning company, and her phone has barely rung in a month. She does not know whether she needs a list of names, better emails or something else. She just needs new business.

Anthropic's Small Business plugin, in the GitHub repository anthropics/knowledge-work-plugins, has a skill for this situation called grow-pipeline. It fills the sales funnel end to end: it reads the market and the competition, builds a ranked list of named prospects with a reason attached to each, writes personalized outreach in the owner's own voice, and logs every touch to the CRM.

The skill is meant for owners who want new business generally, not only a list or a single email. Marisol can ask in plain words, such as "I need more leads," "fill my funnel," or "sales has gone quiet, get something moving."